"Why didn't we test that one?" asks a product manager at a company that uses the Claude API to sort incoming freight invoices. The engineer's speed report simply left several ideas blank, and she no longer remembers why each was skipped.

The measured latency search, which weighs many changes on an eval, closes that gap in its options table. A lever (a change that might reduce latency) marked "not tried" always carries its reason, taken from eight choices:

- doesn't apply here
- not available
- already in the baseline
- not asked for
- small expected gain
- above your cost limit
- out of budget
- needs an eval

The baseline is the current setup. If the invoice pipeline already uses caching, for example, that row reads "not tried: already in the baseline". An idea that the measuring budget could not cover reads "not tried: out of budget".